Priya maintains a software vendor's onboarding site, and a ticket asks her for two changes to its shared support sessions: switch on the ability to mark up the page, and mask a promotional banner that clutters the view. The Cobrowse SDK API reference in the Zoom plugin for Claude has a config option for each request.

In the Zoom Cobrowse SDK config, `features.annotations` is a boolean that enables annotations, so Priya sets it to `true`. The option `masking.selectors` is an array of CSS selectors to mask, a CSS selector being the pattern that picks out page elements. Because its type is array, the banner's selector goes in as an item of a list even when it is the only one. Both options belong to the `config` object passed to `new ZoomCobrowse(config)`.